An analyst at an asset manager is deciding whether to ask for extra graphics and wonders whether the final document will use every one or only a selection. In the initiating-coverage skill of Anthropic's financial-services repository, Task 5 (Report Assembly) embeds all of the charts created in Task 4 (Chart Generation), which number between 25 and 35. The stated reason is visual density, at about one chart per 200-300 words. Any of the ten optional charts (19-27 and 35) that he requests in Task 4 will therefore appear in the final DOCX report alongside the 25 required ones. Task 5 takes the charts from the zip file that Task 4 delivers and cannot start until Tasks 1-4 are complete.